# Worked Example: Pricing an Extraction Job on the Claude API

A team wants to pull structured fields out of about 5.55 million words of product listings and expects 1 million tokens of output in total.

**Step 1: convert words to tokens.** The current Claude tokenizer, which arrived with Claude Opus 4.7, fits roughly 555k words (2.5M Unicode characters) into 1M tokens. The listings therefore come to about 10M input tokens. The figure of about 750k words per 1M tokens belongs to models before Claude Opus 4.7 and would understate the count here.

**Step 2: apply base prices.** MTok means one million tokens.

| Model | Input / output per MTok | Job cost |
| :-- | :-- | :-- |
| Claude Fable 5.2 | $8 / $40 | $120 |
| Claude Opus 5.6 | $4 / $20 | $60 |
| Claude Sonnet 5.6 | $2 / $10 | $30 |
| Claude Haiku 5.5 | From $0.10 / from $0.50 | From $1.50 |

**Step 3: consider batching.** Batch API requests are 50% off, which brings the Claude Sonnet 5.6 run to $15.

**Step 4: price cache reads per model.** Input read from the prompt cache is billed as a share of the base input price, and the share varies. It is 2.5% on Claude Fable 5.2 and Claude Fable 5.1, 5% on Claude Opus 5.6, Claude Opus 5.5, Claude Sonnet 5.6 and Claude Sonnet 5.5, and 10% on other models. One million cached tokens read on Claude Sonnet 5.6 cost $0.10.

**Step 5: match the model to the work.** Extraction at high volume is one of the tasks Claude Haiku 5.5 is meant for, along with classification and routing. Claude Sonnet 5.6 is the model that best combines speed with intelligence.